"Control plane" and "data plane" name the two halves of the recommended division of work in Claude Managed Agents (beta). The control plane means creating and updating agents and environments, and it belongs to the `ant` CLI, which syncs version-controlled definition files through `ant apply`. The data plane means running sessions with the stored agent ID, and it belongs to application code. In a Java application, that is the code calling `client.beta().sessions().create`.